**Writing error handling for federation rule archiving. Any endpoint-specific error I should catch, and where in the response does it show up?**

The Claude API's Archive Federation Rule endpoint, `POST /v1/organizations/federation_rules/{federation_rule_id}/archive`, lists one specific code: `sandbox_egress_restricted`, which comes with HTTP status 403. Read it from `error.details.error_code` in the response body, since that nested field is where the code appears. Your handler shouldn't stop there, because this endpoint, like any other method, can also return the general HTTP errors. A reasonable approach is to check `error.details.error_code` for `sandbox_egress_restricted` on a 403 and route everything else to your general error handling.